A volunteer who maintains the Android app for a community choir wants members to tap one button and land in the weekly online rehearsal. Her question is how the app knows which meeting to open.

The answer is `ZOOM_MEETING_NUMBER`. In the Android Meeting SDK reference of the Zoom plugin, found in Anthropic's knowledge-work-plugins GitHub repository, this environment variable holds the meeting identifier. Its requirement is listed as "Join/start", meaning it is needed both when a singer joins the rehearsal and when the director starts it.

The reference gives three places to find the number: the Zoom invite, the web portal, or the Meetings API. For one rehearsal, she can copy it from the invite the director sent. If the app should fetch it in code, the Meetings API is the programmatic source among the three.